**What a Claude Skill Is and What It Contains**

Anthropic's guide "How to create Skills: Key steps, limitations, and examples," published November 19, 2025, defines Skills as custom instructions that extend Claude's capabilities for specific tasks or domains. A skill is written in a file named SKILL.md, and creating one teaches Claude how to handle particular scenarios more effectively.

The guide locates the power of skills in three abilities. Skills encode institutional knowledge, they standardize outputs, and they handle complex multi-step workflows. Without a skill, such workflows would require explaining the same thing repeatedly or investing in a custom agent. An author can write a skill manually or use Anthropic's skill creator template, and the guide recommends building the SKILL.md file from that template and tailoring it from there.

Every skill needs three core components. The name is a clear identifier. The description says when the skill should activate. The instructions say how to execute the task. These parts play unequal roles in triggering, which is the guide's term for Claude's ability to call a skill for specialized knowledge or workflows. Only the name and the description influence triggering, so nothing written in the instructions affects whether the skill is called.

For the name, the guide asks for something short, straightforward and descriptive, written in lowercase letters with hyphens. Its two examples are `pdf-editor` and `brand-guidelines`, each of which states the skill's subject in two words.